**Anthropic support or the account team: PHI with 30-day retention models**

Anthropic support (https://support.claude.com) and the organization's account team are the contacts when protected health information (PHI) has to go to a model that requires 30-day data retention, such as Claude Opus 5.6, Claude Fable 5.2 or Claude Mythos 5.2. The subject to raise is a separate HIPAA-ready organization for that Claude API workload. Send no PHI until they confirm that the organization is ready.